The internal-investigation skill, part of the employment-legal plugin in Anthropic's claude-for-legal repository, saves its draft investigation memo as a file named `memo.md`. The file goes inside the investigation's own folder, `investigation-[slug]`, under the plugin's configuration directory. The full path, with `[slug]` as a placeholder, is:

```
~/.claude/plugins/config/claude-for-legal/employment-legal/investigation-[slug]/memo.md
```